**Connecting the tutorial client to a Python or Node.js server**

One TypeScript client can talk to Model Context Protocol (MCP) servers written in different languages, because the client in the "Build an MCP client" tutorial receives the full server start command rather than only a file. For a Python server that command is `uv --directory /path/to/server run server.py`, and for a Node.js server it is `node /path/to/build/index.js`. Compile the client with `npm run build`, then append either command to the client's own launcher:

```bash
node build/index.js node /path/to/build/index.js
```

The launcher in every case is `node build/index.js`.